`messages.stream()` on an `anthropic.Anthropic()` client opens a streamed Claude Messages API response in the Python SDK, and it takes a `thinking` argument alongside `model`, `max_tokens` and `messages`. The call below streams from `claude-opus-5-6` with adaptive thinking, where Claude determines whether to think, and requests a summary of the reasoning.

```python
client = anthropic.Anthropic()

with client.messages.stream(
    model="claude-opus-5-6",
    max_tokens=20000,
    thinking={"type": "adaptive", "display": "summarized"},
    messages=[
        {
            "role": "user",
            "content": "Plan a no-downtime move of a 2 TB orders table.",
        }
    ],
) as stream:
    for event in stream:
        print(event.type)
```